**Deployment names in Microsoft Foundry requests**

A deployment name is what each request to Microsoft Foundry specifies, and a self-hosted Claude Managed Agents server fills it with the model ID. When a deployment is called something else, add a mapping under `model_id_overrides` in the settings file. Here, `claude-opus-5-6` is served by a deployment named `team-a-opus`:

```yaml
inference:
  provider: foundry
  foundry:
    resource: my-resource
  model_id_overrides:
    claude-opus-5-6: team-a-opus
```